An organization that lets its people connect work or school Microsoft accounts to Claude may want certain files and email messages blocked. It can do this on the basis of how that content is labeled. The feature is blocking content by sensitivity label, which the Microsoft 365 connector supports for both files and email under work or school accounts.